# Migration memo: taking Claude web search to another cloud platform

**Situation.** An application on the Claude API declares the web search tool as `web_search_20260318` and will also be deployed through a cloud provider. The tool is stable on all five supported platforms, but not every platform offers every version.

**The versions involved.** `web_search_20250305` is basic search. `web_search_20260209` adds dynamic filtering, where Claude writes and runs code that filters search results before they enter the context window. `web_search_20260318` adds response inclusion control for agentic workflows.

| Platform | Web search | Dynamic filtering |
|---|---|---|
| Claude API | Stable | Available |
| Claude Platform on AWS | Stable | Available |
| Claude Models on Google Cloud (Anthropic managed) | Stable | Available |
| Claude Models on Google Cloud (Google managed) | Stable, `web_search_20250305` only | Not available |
| Microsoft Foundry | Stable, listed as `web_search_20250305` only | Available on deployments hosted on Anthropic |

**What changes in the request.** On Google-managed Claude Models on Google Cloud, the tool entry has to name the basic version:

```json
{"type": "web_search_20250305", "name": "web_search"}
```

Microsoft Foundry calls for one more check. Its platform listing carries the same basic-only limit, yet Foundry deployments hosted on Anthropic do support dynamic filtering, so find out where the deployment is hosted before choosing a version. The two Google Cloud offerings have nearly identical names, and only the Anthropic-managed one supports dynamic filtering.

**A model-specific exception.** Claude Mythos Preview has a shorter platform list for web search: the Claude API, Claude Models on Google Cloud (Google managed), and Microsoft Foundry. Claude Platform on AWS and the Anthropic-managed Google Cloud offering are not on that list, so the table above does not apply unchanged to a workload built on Mythos Preview.